Consider two limits on the length of a Claude response, one of 20,000 tokens and one of 30,000. In the Claude API Rust SDK they land on opposite sides of the threshold for streaming, which is a `max_tokens` of 21,333. The larger one is above the threshold, so a non-streaming `create()` call under the default timeout would fail before anything is sent. The method for the 30,000-token request is `client.messages().create_stream(params)`, which delivers the response as a stream of events.